`cmek_operation_unsupported` and `cmek_not_ruled_out` differ in which organizations receive them, not in what they refuse. CMEK stands for customer-managed encryption keys. In the Claude Tag API, a beta for Claude Enterprise organizations only, the first code means that the organization uses CMEK. The second covers an organization that uses CMEK, is approved for it, or has a setup in which Anthropic can't rule it out. Under either `400` code, adding repositories or plugins to a Bundle is refused, and so is adding or updating credentials or domain entries.